**If Anthropic flags abuse coming from our Cyber Verification Program workspace, I assume they handle it and we just get a notice. Is that right?**

That isn't how it works. The Cooperation requirement of Anthropic's Cyber Verification Program (CVP) puts work on the customer. When Anthropic identifies abuse, you must investigate it within 48 hours and work with Anthropic to remediate it. Misuse inquiries carry their own deadline: you must respond within seven days. Separately, under the Ongoing Review requirement, Anthropic may ask you to provide evidence that you comply with the CVP Security Requirements. Cooperation and Ongoing Review both apply at every CVP access level, and to individuals who hold a grant.